**We named a helper agent `anthropic.advisor` and listed it under `subagents`. Now the request returns a 400 in Managed Agents. Why?**

The name is taken. In Claude Managed Agents (beta), the `advisor` setting gives the primary thread a model to consult for guidance, and enabling it reserves the name `anthropic.advisor`. While the setting is enabled, neither `subagents.predefined_agents` nor `workflows.predefined_agents` can hold an agent with that literal name, and the request is rejected with a 400 validation error. Give your helper a different name. If the intent was to register the advisor itself, that can't be done through either list. It is configured only through its own setting, `{"type": "enabled", "model": "..."}`, in the `multiagent` block. Advisor models aren't available on Amazon Bedrock.